Ravi, a freelance consultant, wrote a tool that archives plugin files for one client and wants to reuse it for a second. The first client has Claude Enterprise. The second is a startup that builds on the Claude API and manages everything in the Claude Console.

The tool depends on Anthropic's Plugins API, including its Download Plugin Version Archive endpoint, `GET /v1/organizations/plugins/{plugin_id}/versions/{version}/content`. That API is available to Claude Enterprise organizations only. Claude Platform (Claude Console) organizations cannot use it, so the startup's organization is out of reach for this tool.

Availability has a second condition: organizations with HIPAA readiness enabled cannot use the Plugins API either. Before promising the tool to a new client, Ravi should confirm that the client's organization is on Claude Enterprise and does not have HIPAA readiness enabled.